Someone who wants to try the shopping and merchant agents in anthropics/commerce-agents picks one of the four example verticals (`retail/`, `travel/`, `telecom/` or `entertainment/`) and opens that vertical's README. There they find the ports it uses, sample prompts for both surfaces, and a list of what the vertical adds to the libraries. Starting the chosen demo takes one command, which calls the `run_demo.py` script:

```bash
python scripts/run_demo.py <vertical>
```